A new hire on an HR policy Q&A product is told to document the secrets that its customer-management service needs. She has written down "one Anthropic credential" and wonders whether that covers everything.

Linked billing in Claude Platform OAuth (beta) uses three, each for a different job.

Checking a customer's status, or using the unlink endpoint, takes the app's operator service account with an access token from Workload Identity Federation. That token must come from a federation rule with the `workspace:developer` scope, which is the default.

Unlinking through `auth.claude.com` takes the app's client authentication instead. This is a client assertion, a JWT for the app's **Expected audience**. Anthropic's samples read it from the file named by the `CLIENT_ASSERTION_FILE` environment variable, or it is pasted in place of `YOUR_CLIENT_ASSERTION_JWT`.

Reading usage from the back end takes an Admin API credential.